Two people at a home-health agency each thought the other was handling the rollout. The chief operating officer is Primary Owner of the agency's Claude Enterprise organization, and the IT administrator manages its Macs and Windows laptops. They need a division of work and an order.

Setting up Cowork (local mode), meaning local Cowork sessions in Claude Desktop, under the HIPAA configuration splits between these two roles. The Primary Owner applies the HIPAA configuration. The IT or security administrator prepares the macOS and Windows computers where members run Cowork, which includes updating Claude Desktop and allowing its network access.

Anthropic recommends that the administrator start with the computer preparation and complete it before the Primary Owner applies the configuration. In practice, the administrator finishes the laptops and tells the chief operating officer, who then applies the setting.